An unfinished CA replacement is one reason to put an old fingerprint on the expected list during a Claude Enterprise MCP tunnel check. A failed replacement or a lost certificate authority (CA) is treated the same way. The condition is that a proxy might still serve the old server certificate, and proxies on added hosts count. When it holds, take the old CA's fingerprint from your records and add it, because the fingerprint command may not print it.